Hana maintains an open-source Claude Code mod that displays a test-coverage graph. She labeled the picture "graph" and moved on. A user soon wrote in confused: all they saw was the dim word "graph", which told them nothing.

The graph is an `Image` element, and its `alt` text is what many users read instead of the picture. Claude Code shows the `alt` text, dimmed, in any terminal other than kitty 0.28 or later, Ghostty, and iTerm2 3.5 or later (iTerm2 also requires Claude Code v2.1.305 or later). It also appears in other cases, among them sessions inside GNU screen, every background session, and tmux sessions that miss a requirement for drawing.

For that reason a mod author should write `alt` text that stands on its own. Hana can replace "graph" with a sentence such as "Coverage rose from 61% to 74% over the last five builds."